A small consultancy already hosts several tools on one domain, and its developer, Priya, wants to add a live meeting-transcript dashboard under its own subfolder instead of buying a new hostname. The dashboard is built on Zoom Realtime Media Streams (RTMS), and nginx sits in front of everything.

The RTMS quickstart in the Zoom plugin of Anthropic's knowledge-work-plugins repository covers this case of deploying behind nginx with a path prefix such as `/my-app/`. It gives three rules. First, the Socket.IO path in the browser has to match what nginx is configured to serve. Second, API calls have to use relative paths. Third, nginx has to proxy the WebSocket location to the backend.

With `/my-app` as her prefix, Priya points the socket at `/my-app/rtms-socket`, builds API URLs from the current page path instead of calling `fetch('/api/sessions')`, and adds a `location /my-app/rtms-socket` block to nginx.